**Switching tiers mid-afternoon**

A legislative staffer is drafting a long report and has used much of her allowance. Her admin, Omar, thinks of moving her to another tier to give her a fresh start, and plans to warn her it may take a day.

In Claude for Government, a seat tier change made on the **Users** page takes effect on the user's very next request, with no waiting period. Any Claude model that isn't among the new tier's allowed models becomes unavailable to her immediately, so Omar should confirm the new tier includes the one she is using. The move also gives no fresh start: her usage counters are not reset, and her existing usage is measured against the new tier's limit on her next request.